`sandbox.filesystem.ask` lists paths for you to approve before sandboxed commands use them in Claude Code v2.1.354 or later, but a permission prompt isn't guaranteed. In some cases the path is blocked and no prompt appears. These include `claude -p` runs and entries that come from the Enterprise Admin Console or from parent settings.